**Q: I've handled bookkeeping for years. When a batch of customer payments comes in, I expect I'd have to give them to Claude one message at a time for Zoho Books. Is that so?**

No, one message is enough. The Zoho Books plugin for Claude lets you record several customer payments in a single request, and the same goes for expenses. On matching, the plugin's Claude marketplace listing says that "Claude records each payment against the right invoice." If five customers paid today, for example, you can list all five payments in one chat message once Zoho Books is connected to Claude.